**Setting up the benchmark harness for our Claude Fable 5.1 → 5.2 upgrade. Is one run at a single effort level enough, or should I test several? If several, where do I begin?**

Test several, and begin at `high`. That is the default effort level on Claude Fable 5.2 (`claude-fable-5-2`), so it makes the natural baseline row in your results. Running the same evals across a range of effort levels is called an effort sweep, and it belongs in the eval rerun for this migration.

The setting matters because adaptive thinking is always on for Claude Fable 5.2, and the effort parameter controls how deeply the model thinks. While sweeping, watch long multistep tasks at `low` and `medium`: Claude Fable 5.2 ends a turn before the work is done more often at those levels.